Every script in a climbing gym's repository opens with the same homemade block, which prompts for a password-like string and passes it along so that Claude can write route descriptions. The developer is tired of typing it and unsure which of two credentials is right.

Calling Claude from code takes a Developer API key, a secret created in the Claude Console. The prompt block can be deleted, because the Claude SDK and the CLI pick the key up automatically from one environment variable:

```bash
export ANTHROPIC_API_KEY="sk-ant-..."
```

That command covers the current shell session. The second credential, an Admin API key, has a different job: it manages an organization. For generating route descriptions, the Developer API key is the one that belongs in `ANTHROPIC_API_KEY`.